One GitHub repository produces identity tokens whose `sub` claim ends differently by event: `pull_request`, `environment:...` or `ref:...`. When a single Workload Identity Federation rule must admit several of those event types to the Claude API, use the wildcard value `repo:your-org/your-repo:*` and add a `claims.ref` constraint alongside it. In every other case, keep the Anthropic federation rule narrow so that it covers just the trusted GitHub Actions runs. The field that holds the narrow or wildcard value is `subject_prefix`.